Creating, getting, editing, deleting and searching are the five actions named in the watchlist tools of one Claude marketplace entry for financial research. In that order, the tools are `bigdata_create_watchlist`, `bigdata_get_watchlist`, `bigdata_edit_watchlist`, `bigdata_delete_watchlist` and `bigdata_watchlist_search`. They appear among the tools that Bigdata.com lists on its page in the Claude marketplace.